A commercial greenhouse grower maintains a spreadsheet of agent IDs that may use the irrigation MCP server, and someone retypes it into the vendor's admin page each month. The platform engineer would rather have the company's identity provider decide which agents get in.

The agents would authenticate with workload authorization grants (WAG), the Claude Managed Agents feature that lets an agent access an MCP server under its own identity with no stored secret. Using an identity provider to control which agents get access is in beta.

Integration details come through the access request. WAG itself is in beta and available by request at https://claude.com/form/workload-authorization-grants, and the engineer should mention the company's identity provider by name when submitting that request for the organization.